Five tools come with the Claude marketplace listing that brings D&B credit and portfolio risk workflows to AI. The folder-named pair is `list_folders` and `manage_folder`, the company-named pair is `get_company_report` and `get_company_ownership_tree`, and the fifth is `fa_search_tool`. All five belong to D&B Finance Analytics, a product for finance and credit teams that cannot be used without a license for it.